**Q: Every ip-legal infringement triage ends with the same fixed five options, doesn't it?**

Not quite. The infringement-triage skill in Anthropic's claude-for-legal repository does tell Claude to close with a next-steps decision tree, the one defined in the `## Outputs` section of the plugin's CLAUDE.md. That tree has five default branches: draft the X, escalate, get more facts, watch and wait, and something else.

The skill calls those branches "a starting point, not a lock-in," and it tells Claude to customize the options to what the triage just produced. Choosing among them is left to the attorney. As the skill puts it, "The tree is the output; the lawyer picks."